The `uninstall` skill, headed `/uninstall`, belongs to the Legal Builder Hub plugin in Anthropic's claude-for-legal GitHub repository. It removes a community skill that was installed through the hub, and it takes the name of that skill as its argument:

```yaml
name: uninstall
argument-hint: "[skill name]"
```

Its description says to use it when a user wants to fully remove a community skill, with requests such as "uninstall [skill]" or "remove this skill", rather than just disable it.